A small logistics company runs an overnight TypeScript job in which Claude works through shipping exceptions. Now and then a turn stops early, so the company's developer, Ngozi, wrote a wrapper loop that notices the cut-off and tries to get Claude going again. She would like to delete that loop.

The Anthropic TypeScript SDK has a ready-made piece for this job. Version 1.25.0, released on 2026-12-22, added `betaAutoResumeMiddleware`, a middleware that resumes a turn that stops early. It carries "beta" in its name. The same release also extended the SDK's threads so that they can resume a turn from its token. Ngozi upgrades to 1.25.0 or later and has two routes: the middleware does the resuming of early-stopped turns for her, and code that works with threads can resume a particular turn from that turn's token.